**Briefing for clinic students: how your supervisor's settings shape the legal-clinic plugin**

If your law school clinic uses Anthropic's legal-clinic plugin (GitHub repository anthropics/claude-for-legal), your supervising attorney made two choices during its one-time setup interview that affect your daily work. One governs review, and the other governs how much the plugin's skills write.

**How your work gets reviewed**

In a clinic with a formal review queue, the `supervisor-review-queue` skill is on. Anything you produce that is client-facing or court-bound waits in the queue until the professor reviews it and approves or edits it. It is released after that, and each approval is logged.

Where the clinic uses configurable flags, no queue holds your work. Triggers such as deadlines, sensitive topics and court filings put "CHECK WITH [PROFESSOR] BEFORE SENDING" on the output, and checking in is your responsibility.

With the lighter-touch style, you will see the standard AI-assisted label and verification prompts but no extra gates or queue. Your professor supervises through what the clinic already does, such as case rounds and one-on-ones, and not through the plugin.

**How much the skills write**

The second choice is the pedagogy dial. On Guide, the default, you receive structure, supply the substance yourself and get feedback. On Assist, the skill produces work product for you to review and edit. The setup interview calls Assist the fastest and least pedagogical setting, good for high-volume clinics.

Teach leaves the drafting to you. The skill produces no work product, responds with Socratic questions and feedback, and shows a model only after you have made two attempts. The interview describes Teach as the slowest and most pedagogical setting, meant for clinics where learning is the primary goal.